Priya manages the treasury of a mid-sized importer. She already works in Claude and would like current market data in the same conversation, covering currencies, bonds and interest rates, so that she no longer has to copy numbers in from another screen.

The LSEG Connector is meant for this. LSEG is London Stock Exchange Group, and its connector appears in the Claude marketplace on claude.com under the name "LSEG". According to its listing, the connector provides real-time access to LSEG's financial market data ecosystem, spanning asset classes and domains. That breadth matters to Priya because her questions cross several markets.

To get it, she opens the marketplace page at https://claude.com/marketplace/plugins/london-stock-exchange-group and selects "Add to Claude", which opens in a new tab.